**Four Beliefs That Wreck an Eval Hill-Climb**

Hill-climbing tunes a Claude-powered app through repeated runs of a fixed eval. Each belief below sounds reasonable, and each should be tested before the first round.

**"The score didn't move, so the model can't do this."** When the score depends on a tool the agent is supposed to call, a flat result may mean the tool was never available. Look at the agent's tool list and confirm the tool is on it. Wiring gets checked first; a verdict on the model's ability comes afterward.

**"A huge gain means we found a breakthrough."** Phantom results look exactly like breakthroughs. Summing values that should have been averaged, or a similar aggregation slip, can yield a spectacular figure. Treat any number that seems too good to be true as a measurement bug until a manual cross-check says otherwise.

**"We know which model we tested, because we set it in the config."** Only the API response shows what served the request. Run a single smoke case and read its `model` field. A silent substitution on the server side would void every comparison in the climb.

**"Low scores mean the harness needs fixing, and a grading fix means paying for a new baseline."** The fault may sit in the rubric or the expected value. Left alone, that error sends round after round chasing harness changes for a problem of measurement. Correcting it requires no new model run: fix the rubric or ground truth, then re-run just the judge on the baseline transcripts already stored, before round 1 begins.